**How much does raising effort help Claude Fable 5.1 on research tasks?**

We run Claude Fable 5.1 at `high` effort for every research job, because I've always assumed `low` would wreck the reports. Is the drop really that steep?

It was modest in Anthropic's measurements. On DeepResearch Bench II, a benchmark of research tasks scored with rubrics, Claude Fable 5.1 on the Messages API reached 60.2% at `low` for $3.85 per task. At `medium` it got 62.1% for $4.77, and at `high` 62.5% for $6.10. The whole climb from `low` to `high` was worth 2.3 points, with a 95% interval of 1.3 to 3.3. That gain is measurable, but most of it (1.9 points) had already arrived at `medium`. These figures cover the 44 tasks answered by every setting and fully graded by the judge.